Researchers who want Claude to work from passages of actual scientific papers need a way to bring that material into Claude. Wiley offers one: an integration that supplies the most relevant snippets of research papers through authenticated access. It is built on remote connectors, a capability of Claude that the integration relies upon in order to function. The name to look for among Claude's connectors is Scholar Gateway, which is currently in Beta and requires a Wiley subscription.